The top number from a blood pressure cuff has to go into a sandbox server, and the device integrator handling it is unsure how to label the measurement and how to write its unit.

A sample FHIR R4 Observation, the resource that records a measurement, answers both questions. It appears in the `fhir-developer` skill of Anthropic's experimental Claude for Healthcare plugin. Systolic blood pressure is coded as LOINC `8480-6` under the system `http://loinc.org`. The number goes in `valueQuantity`, where the unit appears in two spellings: `unit` is `mmHg`, while `code` is `mm[Hg]`, with square brackets, from the system `http://unitsofmeasure.org`.

```json
"code": {"coding": [{"system": "http://loinc.org", "code": "8480-6", "display": "Systolic blood pressure"}]},
"valueQuantity": {"value": 120, "unit": "mmHg", "system": "http://unitsofmeasure.org", "code": "mm[Hg]"}
```